**Q: How does my hook tell Claude Desktop's own MCP servers from other ones?**

Check `built_in`. Claude Code 2.1.337 added `built_in` to the details about an MCP server that Claude Code passes to hooks. Claude Desktop sets it on its own servers, so a hook that reads those server details can recognize them by that field.

The distinction matters because of what those servers can do: some of Claude Desktop's own servers run commands or control the computer. A hook author who wants to handle such servers differently has had `built_in` available in the MCP server details since version 2.1.337.